**Briefing: from finished code to a shared artifact in web-artifacts-builder**

*Subject.* This briefing covers the packaging and testing stages of web-artifacts-builder, a skill in Anthropic's anthropics/skills GitHub repository for building multi-component claude.ai HTML artifacts with React.

*Precondition.* An `index.html` file must sit in the project's root directory before the app is bundled.

*Command.*

```bash
bash scripts/bundle-artifact.sh
```

*What happens inside the script.* It performs four jobs. The bundling dependencies are installed, and these are parcel, @parcel/config-default, parcel-resolver-tspaths and html-inline. A `.parcelrc` config is created with path alias support. The app is built with Parcel, and no source maps are produced. All assets are then inlined into a single HTML file using html-inline.

*Output.* The script creates `bundle.html`. All JavaScript, CSS and dependencies are inlined in this one self-contained file, so it can be shared directly in Claude conversations as an artifact. Sharing it with the user is the next step of the workflow.

*Testing.* The skill describes testing or visualizing the artifact as "a completely optional step" and adds: "Only perform if necessary or requested." It does not tie the step to one tool. Claude is told to use the tools that are available, including other Skills or built-in tools like Playwright or Puppeteer.